# Workspace Members in the Claude API: Two Paths, Five Endpoints

The beta organization reference of the Claude API has a group of endpoints called Members, which deals with the members of a workspace. The group contains five endpoints: List Workspace Members, Create Workspace Member, Get Workspace Member, Update Workspace Member and Delete Workspace Member. Every one of them sits under the same base path, `/v1/organizations/workspaces/{workspace_id}/members`. The braces mark a path parameter, a placeholder that the caller replaces with a real value, so `{workspace_id}` is where the ID of the workspace goes.

Two endpoints use the base path exactly as written. List Workspace Members sends a GET request to it, and Create Workspace Member sends a POST request to it:

```
GET  /v1/organizations/workspaces/{workspace_id}/members
POST /v1/organizations/workspaces/{workspace_id}/members
```

Because these two paths are identical, the HTTP method is the part that separates listing the members of a workspace from creating a member. Neither path contains a user ID.

A longer form of the path appends a second parameter, `{user_id}`. Get Workspace Member uses this form with the GET method:

```
GET /v1/organizations/workspaces/{workspace_id}/members/{user_id}
```

Here the member is identified by two values together, the workspace ID and the user ID. List Workspace Members and Get Workspace Member therefore share the GET method and differ in their paths: the first path ends at `members`, while the second continues to one user. The names of the endpoints reflect this difference, since "Members" is plural in List Workspace Members and "Member" is singular in Get Workspace Member.